The HIPAA configuration affects Claude Code cloud sessions in two ways. In an organization where it is applied, members can't use `/web-setup`, the terminal command that connects GitHub by sending a local `gh` CLI token to a Claude account. Cloud sessions themselves can still become available: an Owner can turn them on once the unified HIPAA configuration is applied. Members should ask an Owner whether it's applied and whether cloud sessions are on.